The Scheduled Repository Reviewer recipe in the Claude Agent SDK cookbook (anthropics/claude-cookbooks) is designed to run unattended. It sets the permission mode as follows and combines it with pre-approved tools:

```python
permission_mode="dontAsk"
```

Two bounds limit each run: `max_turns` caps the number of turns a run can consume, and `max_budget_usd` caps how much it can spend.